A LinkedIn user might want a newsletter turned into a post and queued for the next morning. Another might want three hooks that are working in their niche, with a draft written for each. A third might ask how their posts did this month and what to do next. These three requests are the examples Taplio uses to show how its plugin for Claude takes instructions in plain language, with no tab switching or copy and paste, by Taplio's account.